**Q: We already give the executor a task budget and a tight `max_tokens`. I assume the advisor is capped by those?**

It is capped by neither. In the Messages API's advisor tool (beta), the advisor model runs as a separate sub-inference from the executor, the model serving your request. The top-level `max_tokens` bounds executor output only, and the advisor's tokens are not drawn from a task budget applied to the executor.

To limit how much the advisor generates, add `max_tokens` to the advisor's tool definition, the entry in `tools` with type `advisor_20260301`. That option belongs to the Messages API. Managed Agents configures `advisor` in the agent's `multiagent` block and has no `max_tokens` option for it.